Priya has just joined a small software firm as its first product marketer. Her manager wants regular briefings on other companies in their space, and she wonders whether there is a ready-made add-on for Claude built for that kind of work.

The Claude marketplace has a plugin for this called LMTY Skills. Its listing opens by describing it as "AI skills for company and market research," which matches the job Priya has been given.

The displayed title and the name in the web address differ. The page is headed LMTY Skills, while the marketplace lists it under the name `competitive-skills-by-lmty`. Priya can find it at this address:

```
https://claude.com/marketplace/plugins/competitive-skills-by-lmty
```